Poking around in browser developer tools, a junior developer at a community radio station finds that one style rule makes an unwanted element vanish from the Zoom meeting embedded on the station's site. She opens a pull request, and her reviewer hesitates.

The reviewer has grounds. The Component View UI customization reference in the Zoom plugin, a partner-built Claude plugin in anthropics/knowledge-work-plugins, advises against using CSS hacks as a primary strategy. It grants that CSS selectors can sometimes hide Zoom Meeting SDK elements, then lists three drawbacks: the approach is fragile, it can break accessibility or flow, and it may violate intended product behavior.

Its instruction is "Use official knobs first." In Component View, the npm form of the web SDK, that means checking the options passed through `client.init({ customize: { ... } })`, such as `customize.meetingInfo`, before relying on a selector.